"Lay the groundwork" is a section of the Claude Academy course AI Fluency for Scientists (beta). It teaches that planning comes before handing work to an AI: a scientist should decide how to collaborate with the AI and what data they feel comfortable sharing with it. Learners leave with an understanding of different approaches to collaborating with AI and with rules for what they want to share.